**Must I bring the sandbox back up before a follow-up message?**

*I left my session idle for ten minutes on self-hosted Claude Managed Agents (Docker Compose), and its container is gone. Do I start it by hand, or make a new session?*

Neither. Send your next message to the same session, and a new sandbox container starts for it. On the Compose stack, a session is not tied to one container from beginning to end: the container that runs the agent's tools exits about a minute after a turn finishes, so a missing container after ten idle minutes is normal. You can watch the replacement appear by running this on the Docker host while the agent answers:

```bash
docker ps --filter label=cma-server.sandbox
```